After bringing work from the standalone Claude Design site into Claude, a few routine tasks change. Reusing a template means duplicating it, because it shows up as an ordinary project with no template listing. Attaching a local folder calls for Claude for Mac, Claude for Windows or Claude Code, as the web doesn't allow it. Removing a page is permanent and is done through "…" > "Delete" in the Pages menu. Finding a page stored in a folder, or another file, means opening that same menu and looking under All project files.